`slack_grid_channel` differs in shape from the other two channel source types in the Claude Tag API (beta, Claude Enterprise organizations only). A source names the level that a setting's value comes from. `slack_grid_channel` means the same channel under another Enterprise Grid workspace, and it identifies that channel through a `slack` field holding Slack's own `workspace_id` and `channel_id`. By contrast, `slack_channel` (the channel itself) and `slack_parent_channel` (the parent of a code channel, which is a channel started from another one) both use `slack_channel_id`. None of these ID fields is ever `null`.